Ingrid, a backend developer, has a handful of MCP server URLs in her team's configuration and several Anthropic tunnels. She wants to work out which addresses travel through which tunnel.

The deciding value is each tunnel's `domain`, which the `anthropic_beta_tunnels` data source in the Anthropic Terraform provider (public beta) returns for every entry in `items`. The `domain` is a hostname that Anthropic assigns to the tunnel. MCP server URLs whose host is a subdomain of that value are routed through the tunnel.

```hcl
data "anthropic_beta_tunnels" "all" {}

output "tunnel_domains" {
  value = { for t in data.anthropic_beta_tunnels.all.items : t.id => t.domain }
}
```

Ingrid takes the host part of each URL and checks whether it is a subdomain of one of these domains. A match tells her which tunnel carries it.